Beta features in the Python Agent SDK are enabled through the `betas` field of `ClaudeAgentOptions`. Only one beta identifier is defined for use with that field, and it is spelled `"context-1m-2025-08-07"`. The SDK captures the permitted identifier in a Python `Literal` type, and the name of that type is `SdkBeta`.

```python
SdkBeta = Literal["context-1m-2025-08-07"]
```